# How to add jump hosts to Claude Desktop's `sshHostAllowlist`

A jump host, or bastion, is a machine that an SSH connection passes through on its way to the target. Claude Desktop 3.1623.0 or later checks these against `sshHostAllowlist`, the list of hosts allowed for SSH remote sessions. If a jump host in the target's `ProxyJump` or `ssh -W %h:%p <host>` `ProxyCommand` in the device's `~/.ssh/config` is unlisted, connecting and reconnecting fail. Do this work before devices update.

**Before you start:** every listed host is a place where users can start a session, and that session receives your inference credential where Claude Desktop passes one. List a bastion only if you accept sessions on it.

In a terminal on a user's device:

1. Print the SSH settings for a host that users connect to.

   ```bash
   ssh -G build01
   ```

2. Find a `proxyjump` line, or a `proxycommand` line of the form `ssh -W %h:%p <host>`. The latter still counts when it carries `-l`, `-p`, `-J`, `-q`, `-v`, `-N`, `-T`, `-x` or `-a`, and hosts named after `-J` are jump hosts as well. A `proxycommand` that runs something other than `ssh` needs no entry.
3. Run `ssh -G` for each jump host on the line, leaving off any `:port`, and write down the `hostname` it prints.
4. Check the first jump host's output for either kind of line, and repeat step 3 for it if one appears. Such lines on later jump hosts are ignored.
5. Add each hostname, or a wildcard covering it, to the allowlist that applies on the device.
6. Ask users to quit and reopen Claude Desktop.

You may skip `proxyjump` lines only where the built-in SSH client makes every connection, for example with `sshTransport` set to `builtin`. That client refuses any `ProxyJump`, listed or not.